**Running a workflow like filling out a brief**

Starting a "dashboard" or "generate report" workflow was meant to feel like completing a brief, according to Anthropic, once slash commands began opening with structured forms. Users also started seeing their own company's branding across the product, with a home experience redesigned around their organization. Both user-facing changes shipped in Cowork as part of the update Anthropic released on February 24, 2026.